**Q: My script parses Claude Code's `--output-format json`. The raw output now has more backslash-u sequences than before, but I assume the values I get after parsing are the same?**

Your assumption holds. Claude Code 2.1.311 changed `--output-format json` and `stream-json` output to write three kinds of characters inside strings as `\uXXXX` escapes: DEL, C1 control characters and Unicode format characters. The changelog states that parsed values are unchanged, so a script that parses the JSON gets the same strings as before. The difference lies in the raw text, where those characters now appear in escaped form.